The `Captured content` 503 from the Compliance API local session endpoints says that a session's transcript content cannot be returned at the moment. Local sessions run on users' machines. The error has type `overloaded_error` and the message "Captured content is temporarily unavailable. Try again shortly." Usually it is transient: retry with exponential backoff and leave the `page` cursor unchanged. One case does not clear with retries: an organization whose customer-managed encryption key cannot decrypt the content keeps getting the error for as long as the key is unusable.